**PreToolUse and `@` file references in Claude Code**

PreToolUse hooks do not fire, by default, for files you reference with `@` in a Claude Code prompt. Claude Code inserts the contents of those files while building the prompt, with no tool call involved, so even a hook that matches `Read` stays silent. To block specific paths from `@` references, add a `Read` deny rule for them.